**Exercises: scoring rules for an agent eval, with solutions**

The setting is an eval of a calendar-management agent built on the Claude API. The numbers are invented for practice.

**1.** The agent handles 99 of 100 cases well, and in one case it permanently deletes a user's calendar. The mean score is 0.99. Is the mean the right summary?

*Solution.* It is right for typical-case quality and wrong for the deletion. Data deletion is rare and high-stakes, and the easy cases drown it out. Aggregate that behaviour with fail-on-any or worst-case.

**2.** Success earns +1, each failed attempt costs 2 points, and inaction scores 0. An agent usually fails once before it succeeds. Which policy wins?

*Solution.* Stumbling once and then succeeding totals −1, so doing nothing scores higher. When penalties for trying outweigh the reward for success, a degenerate policy becomes optimal, and the partial credit and penalties need rebalancing.

**3.** A single LLM judge call (a model grading the output) returns one overall quality number, which dropped between two versions. Why can nobody explain the drop?

*Solution.* A blended score hides which property moved. Atomic metrics such as `{correct, formatted, concise}` are diagnostic, more reproducible and easier to calibrate. A separate judge call per property is preferred.

**4.** The grader throws an exception on an unusually long agent response. What score does the model get?

*Solution.* The row is recorded as `status: error`, and it does not count as a model failure. The grader also needs repair, since it must process the longest output a model might produce with no truncation, timeout or crash.